**No failed checks to fix, just a note that Anthropic can't check the bucket's setup. Time to dig through AWS?**

Try something smaller first. When an Enterprise Frontier Safeguards (beta) workspace save reports that Anthropic can't check the bucket's setup, look at the workspace's storage settings in the Claude Console. Confirm that your bucket remains selected in both places, **Sealed Safety Data storage** and **Safety Case and Transcript storage**, and then save again.

Handle the shorter error, which says only that workspace settings failed to update, in the same way. If either message appears again after the second save, contact your Anthropic account team.